**After I send tool results, the reply sometimes holds another tool call and my app prints nothing. Bug?**

*Java, beta Messages API, `Model.CLAUDE_OPUS_5_6`. I handle tools inside a single `if`.*

That is expected behavior: Claude can request further tools once it has seen the first results. With the Anthropic Java SDK, swap the `if` for a `while` that runs as long as the stop reason is `BetaStopReason.TOOL_USE`, and gather the calls on every pass:

```java
while (response.stopReason().map(BetaStopReason.TOOL_USE::equals).orElse(false)) {
    List<BetaContentBlockParam> toolResults = response.content().stream()
        .flatMap(contentBlock -> contentBlock.toolUse().stream())
        .map(toolUseBlock -> BetaContentBlockParam.ofToolResult(BetaToolResultBlockParam.builder()
            .toolUseId(toolUseBlock.id())
            .contentAsJson(callTool(toolUseBlock))
            .build()))
        .toList();

    createParamsBuilder.addMessage(response).addUserMessageOfContentBlockParams(toolResults);
    response = client.beta().messages().create(createParamsBuilder.build());
}
```

The `flatMap` step keeps only the tool calls among the response's content blocks. `response` is a `BetaMessage`, `createParamsBuilder` is your beta `MessageCreateParams.Builder`, and `callTool` is your method that executes a tool.